**A secret turned up in the system prompt**

Suppose a secret that has to be deleted sits in `system` for a Claude API conversation on a model with preserved thinking. Editing history is normally avoided, but safety and privacy come first. Erase the secret there and wherever a message or summary echoes it, and replace any compaction block containing it with your own summary. Since the secret was in `system`, no reasoning can be kept: all `thinking` and `redacted_thinking` blocks go, as they would for `tools`. Had it first appeared in a message, only the blocks after that point would be deleted.